`truncated` and `content_unavailable` are two signals of missing content in a Compliance API remote (cloud) session transcript for Claude Enterprise organizations. `"truncated": true` sits on a block that was cut off by one of the byte caps on tool blocks, `tool_use_input_max_bytes` or `tool_result_max_bytes`. `content_unavailable` sits on the message, and it is `true` when none of that message's content can be returned, for example because it exceeds size bounds.